**Will adding the suggested coding system prompt for the advisor tool get Claude Sonnet 5.5 to ask its advisor for help? I assumed that prompt was the missing piece.**

At default effort, it made no difference in Anthropic's test. The advisor tool lets the model doing the work consult a second model. On September 24, 2026, Anthropic paired Claude Sonnet 5.5 with a Claude Opus 5.5 advisor and ran one attempt on each of 20 SWE-bench Pro problems. At `high`, its default effort, Claude Sonnet 5.5 consulted the advisor on none of the 20. The result was zero with the suggested system prompt for coding tasks and zero without it. The check was small, with 20 problems and one attempt each, so confirm the behavior on your own tasks.